# Practice problem: which profile ID goes on the request?

**Setup.** A company offers Enterprise Frontier Safeguards (EFS) on Claude Platform to its end customers, the businesses that use its product. The product includes a non-promptable offering and a promptable one. The company has created one shared user profile marked as non-promptable. Requests are attributed by sending a user profile's ID with each of them. Three requests arrive:

1. Customer A uses the non-promptable offering. It does not store its own safety data or review its own Safety Cases.
2. Customer B uses the non-promptable offering. It stores its own safety data and reviews its own Safety Cases.
3. Customer C uses the promptable offering.

Which requests may carry the shared profile's ID, and who is affected if that profile is later restricted?

**Solution.**

*Request 1* may carry the shared ID. One non-promptable profile on Claude Platform can cover customers like A.

*Request 2* may not. Customer B falls in the group that has to be eligible, and the shared profile does not extend to that group. The company confirms B's eligibility, creates a separate profile for B, and sends that profile's ID.

*Request 3* may not. Traffic from a promptable offering never goes under a shared profile, and that holds even though the same product contains a non-promptable offering. The request carries the ID of a profile created for C.

*The restriction.* A restriction or ban on a shared profile affects every end customer that the profile covers. Here that means Customer A and all others grouped with it. Customers B and C are not among the customers that the shared profile covers.